Cascading routing passes a support ticket down through successive Claude classifiers, each one refining the result of the level above. Building it starts with organizing the intents, meaning the categories of customer request, in a taxonomic tree structure. The next step is to create a series of classifiers at every level of that tree. The result is a hierarchical ticket classifier, an option to consider when there are 20 or more intent categories.